The top-level `effort` value on a request sets the effort level for Claude Fable 5.2, meaning how much the model thinks and how many tokens it uses. Setting a new value on the next request is the way to change levels mid-conversation where the beta per-message effort feature isn't available. This method has a cost, because it can invalidate the cached messages.